# Decision guide: which recovery step does a Claude Desktop offline install on Linux need?

The offline `.deb` of Claude Desktop on third-party (3P), for Ubuntu 22.04 or later, can end up in several broken states. Match the situation to the action.

**Was an install from a `.deb` file cut short?** Run the same install command again, and do it soon. Until then `apt` refuses to install anything else, and that includes Ubuntu's security updates.

**Was a scheduled update from your own apt repository cut short?** Normally you wait, because the daily update commands complete it on their next run. The exception is a repository that no longer holds the new version. In that case run:

```bash
sudo apt-get install --reinstall claude-desktop
```

The device goes back to the version it had before the update. That earlier version has to be available, so leave it in the repository until the whole fleet has the new one.

**Does the app report damaged files?** With `disableAutoUpdates` set to `true`, a message starting **Claude Code's files are missing or damaged** points to the Claude CLI binary. **Failed to start Claude's workspace**, followed by one starting **Claude couldn't install a file from its own package**, points to the VM workspace bundle. Either way, `dpkg --verify claude-desktop` lists the files. Reinstall with the installed version's `.deb`, then restart the app:

```bash
sudo apt install --reinstall ./claude-desktop-offline.deb
```

Devices fed from your own repository use `sudo apt-get install --reinstall claude-desktop` for this repair.

**Is the disk fuller than expected after an update?** Updates require 6 GB free per device. When the app was open during the update, about 2.5 GB of that remains in use until the app restarts.